**Mixed speeds among the calls in one reply**

Calls that arrive together from Claude don't all have to finish at the same pace. If one takes minutes and another returns instantly, an application on the Claude Messages API can answer the fast one right away and put the slow one in the background, marking it with a running result until the final output is ready. This mix is possible because parallel tool use, where a single response calls several tools, allows some of them to be async tools. It requires a model with async tool support.